**A pairing session on a Claude Opus 4.5 floor-plan app**

Two developers are moving a Messages API app from Claude Opus 4.5 to Claude Opus 5.6. The app sends floor-plan images, gets positions back, and calls tools to record them.

**Junior:** The images worry me most. Is there anything to do?

**Senior:** Two things. Anyone sending images who comes from Claude Opus 4.6, 4.5 or 4.1 should recheck what those requests cost and recheck the coordinates. We mark door positions, so both matter here.

**Junior:** Our prompt forces the model to emit a status message at fixed points. Can that stay?

**Senior:** No, swap it for progress updates. That change covers the same three starting models. If the instruction lives in `system`, apply the edit in new conversations. In a conversation that's already running, we might have to drop the blocks that fail.

**Junior:** What about the tool that records positions?

**Senior:** Open the code that reads its input and check how it does that. Only projects on Claude Opus 4.5 and Claude Opus 4.1 have this step, and we're one of them.

**Junior:** After that, do we keep our current settings?

**Senior:** Not without testing them. Every migration to Claude Opus 5.6 includes trying more than one effort level, taking another look at the output token limit, and reading through the prompts again. Thinking is always on with Claude Opus 5.6, and it rejects thinking budgets, so an effort level replaces our old budget. We also need to budget for the tokens in thinking blocks.